**Onboarding briefing: platforms, authentication and fallbacks for PHP developers**

New team members should know three parts of the Anthropic PHP SDK's history before touching our client setup: where it connects, how it authenticates and how it falls back.

**Platforms.** Version 0.14.0 (2026-04-10) added the EU region for Vertex. Four days later, 0.15.0 moved the Bedrock Mantle client to an auth header and enabled the client's upload methods. Claude Platform on AWS received its own AWS client in 0.21.0 (2026-05-11), as an addition separate from the Bedrock clients that earlier releases had introduced.

**Authentication.** Three options arrived together in 0.18.0 (2026-05-04): Workload Identity Federation, interactive OAuth and auth profiles. That release also let headers be set via environment variables and included helpers for MCP (Model Context Protocol) tools. The next day, 0.19.0 allowed an OIDC federation token exchange to target a workspace.

**Fallbacks.** Server-side fallbacks on refusal became supported in 0.28.0 (2026-06-09). Some API providers do not support server-side fallbacks, and 0.35.0 (2026-07-01) added a client-side fallbacks middleware for them. On 2026-07-24, version 0.40.0 extended both sides by adding a default option for server-side fallbacks and expanding the credit token types for client-side fallbacks.

As an exercise, find the earliest release for a service that uses auth profiles and the client-side fallbacks middleware. Auth profiles date from 0.18.0 and the middleware from 0.35.0, which makes 0.35.0 the answer. A second service that uses only the Claude Platform on AWS client needs 0.21.0.